The Claude Code ROI report generation prompt, published in the anthropics/claude-code-monitoring-guide repository, has one listed prerequisite: the Linear MCP server must be configured in Claude Code before the prompt is run. The guide gives this command for the setup:

```bash
claude mcp add linear -s user -- npx -y mcp-remote https://mcp.linear.app/sse
```

It adds a server named `linear` with the option `-s user`, and the part after `--` runs `mcp-remote` through `npx` against the address `https://mcp.linear.app/sse`.